**`Background this session?` with a dynamic workflow running**

The `Background this session?` dialog in Claude Code appears on pressing `←` if a dynamic workflow in the session still has subagents running, and it says how many there are. Backgrounding anyway stops those subagents. Their work doesn't continue from where it stopped: they start over from the beginning when Claude relaunches the workflow in the background session. Choose `Stay` to let them finish first. Background sessions are managed in agent view, a research-preview feature.